**If a database migration call is sitting in my approval queue, can I count on the agent not touching anything else meanwhile? Async tools are enabled.**

You can't count on that. In Claude Managed Agents (beta), an approval in a session with async tools holds back one call. While the migration call waits on your client, the agent's other work goes on, so a pending approval isn't a way to pause the agent. If your design depends on an approval to hold back an action, recheck it before using async tools.

Your client needs full coverage too. It has to handle every call that can need confirmation, meaning those whose `evaluated_permission` is `ask`, and every custom tool that the agent has.